A product operations specialist wants to compare where staff use Claude plugins, in the coding tool or in Cowork, and she is guessing at surface names for her query.

On the Claude API endpoint `GET /v1/organizations/analytics/plugins`, the `product` dimension takes exactly three values, because these are the only surfaces with plugin attribution:

- `claude_code` for Claude Code
- `cowork` for Cowork
- `chat_cowork_unified` for Chat and Cowork unified, meaning Cowork's features inside claude.ai chat

She can break results out with `group_by[]=product` or isolate one surface:

```
GET /v1/organizations/analytics/plugins?date=2026-06-02&filter[]=product:cowork
```

One condition applies to filtering: `chat_cowork_unified` is accepted as a `product` value in `filter[]` only where Chat and Cowork unified is available. Her API key needs the `read:analytics` scope.